On Claude in Microsoft Foundry, speed is decided by the deployment that receives a request. A developer who wants faster output there omits `speed` from the request and targets a deployment of the fast mode model. Those models have their own IDs with a `-fast` ending: `claude-opus-5-5-fast` for Claude Opus 5.5, `claude-mythos-5-2-fast` for Claude Mythos 5.2, and `claude-fable-5-2-fast` for Claude Fable 5.2.